An eval for a Claude-powered application measures whether the app is working. Developers typically build one when they are about to change something and need to know whether the change helped. Common triggers are migrating to a new model, rewriting a prompt, and adding a tool. The `claude-api` skill's `/claude-api build-eval` command is aimed at this situation, and it produces an eval that runs the app on example inputs and grades the outputs.